Summaries are fine for old material in a chemistry-lab troubleshooting chat, but the last few exchanges contain exact concentrations and temperatures. The developer worries that shrinking the history will paraphrase those numbers and throw away the reasoning Claude just did.

The Messages API's on-demand compaction doesn't force a choice between everything and a summary. Released on September 14, 2026, in beta on the Claude API with the `compact-2026-09-04` header, it allowed recent turns to stay word for word after the summary. The developer sends the top-level `compaction` parameter and receives a signed `compaction` block summarizing the messages sent. Later requests begin with that block, in place of the summarized messages, and the recent turns follow unchanged.

The reasoning carries a condition: on models with preserved thinking, the thinking in those kept turns can stay valid.